An internal tools developer wrote an alert that fires whenever someone is taken off a security scan project. This morning it flagged a colleague who had just been put in charge of that project and can still open it. The alert reads the Compliance API feed, `GET /v1/compliance/activities`, and misinterprets one value. In the `claude_code_security_scan_project_member_updated` activity, which tracks access to Claude Code Security scan projects, an `action` of `"member_removed"` does not always mean access was lost. A member who becomes the scan project's owner is recorded as `"member_removed"` too, and keeps access as the owner. The ownership change itself appears as a `claude_security_scan_project_ownership_transferred` entry. The fix is to check for such an entry before reporting a removal as lost access.